**Q: Test result for Inference hooks says "Signing secret required". Did my server reject something?**

No, this result isn't about your server's response. It means your Claude Enterprise organization has no signing secret, so the test request from **Test connection** would go out unsigned. The signing secret is what your AI security server uses to verify the signature on the requests it receives from Inference hooks, and the connection test counts as one of those requests. To fix it, find **Request signing** in the Inference hooks settings in claude.ai, click **Generate secret**, and run the test again.